The Claude Platform version of MCP tunnels is aimed at what you build yourself: apps and agents that use the Messages API or Managed Agents. A tunnel gives Claude a path from those apps and agents to a Model Context Protocol (MCP) server inside your private network. This version is a research preview, and you must request access to it. Tunnels for members who work in claude.ai belong to Claude Enterprise and are set up separately.